**Module and target stack are optional in `modernize-transform`. What happens if I leave them out?**

The Code Modernization plugin's command tells Claude to work them out from the plan on disk. If either the module or the target stack is empty, Claude reads `analysis/$system/MODERNIZATION_BRIEF.md` and takes the target stack named there. For the module, it finds the earliest phase whose `Command:` is `transform` and picks the first module that has no `modernized/$system/<module>/TRANSFORMATION_NOTES.md` yet. When there is no brief at all, the target comes from `INTENT.md` instead. Claude is also told to say which module and stack it picked, so you can see the choice it made.